**A `top_k` of 40 starts failing on Claude Sonnet 4.6**

A request to Claude Sonnet 4.6 on Claude API version `2023-06-01` can send `top_k` 40 successfully, then return a 400 error after one edit. A `temperature` of 0 or a `top_p` of 0.8 can fail the same way. Those values fit the wider ranges: 0 or more for `top_k`, 0–1 for the other two. The edit that shrinks them is turning on `thinking`, which leaves `temperature` 1, `top_p` 0.95–1 and no `top_k`. Opus 4.6, Opus 4.5 and Haiku 4.5 behave identically.